Resolving five clarifying questions at the start takes less time than catching invented details afterward, according to Anthropic's product guide for Claude Cowork. For that reason, users turning kickoff notes into a project plan are told to request the list of ambiguities outright. Adding the phrase "flag anything you had to guess" to the prompt is how the guide suggests asking Claude Cowork for it.